**I've been reporting the `requests` number from the Claude for Government Analytics API as "successful responses." That's what it is, right? I'm also planning to chart web searches from the same rows.**

No, `requests` isn't a success count. It counts the requests that reached Claude, and that includes ones that were canceled and ones that ended in an error. A row showing `"requests": 124` means 124 requests reached Claude in that period, however they finished, so relabel the figure in your report. The field appears in rows from both `/usage` and `/cost`.

The web search chart won't show anything. Usage rows have a `server_tool_use` object, but its `web_search_requests` value is `0`:

```json
"server_tool_use": {
  "web_search_requests": 0
},
"requests": 124
```